# Design note: consistent ad reporting across campaigns with Claude Cowork

**Goal.** Every campaign owner produces a comparable weekly ad recap.

**Report engine.** We build on `/performance-report`, a skill in the Marketing plugin for Claude Cowork. Its report covers key metrics, trend analysis, wins and misses, and prioritized recommendations. It and the plugin's other performance-reporting skills come structured to compare spend, reach, and conversion across platforms and to write the readout.

**Data inputs.** The file route places the Google Ads, Meta, and GA4 exports in one working folder that Cowork reads. Having them side by side is what allows spend to be joined to conversion across platforms with no manual CSV stitching. Connectors, which link Cowork directly to our systems, add to this. HubSpot supplies campaign performance and attribution, tying spend to pipeline, and Google Drive is also suggested for this workflow. BigQuery is optional: it queries ad-platform and GA4 data in the warehouse in place of pulled exports.

**Cadence.** Scheduled tasks are created by typing `/schedule` in the prompt or by opening **Scheduled** in the Cowork sidebar. The weekly instruction is:

```
/schedule Every Monday at 8am, run /performance-report against the connected ad platforms for this campaign, refresh the artifact, write the recap deck to the performance folder, and post the top-three digest to #paid-media.
```

Each run uses fresh data. The artifact it refreshes is the shared output that stakeholders open from one link.

**Consistency.** Once customized, `/performance-report` holds our KPI definitions, deck template, and artifact layout. Sharing that customized skill with teammates means campaign owners report alike, and leadership gets one consistent recap regardless of the program behind it.